**My dashboard is fed purely by Claude Managed Agents webhooks and its session states drift from reality. Can events just vanish?**

Yes. Managed Agents (beta) webhooks are not a durable log, and an event can miss you for three reasons:

- When it was emitted, no endpoint was subscribed to its type. Subscribing afterward doesn't backfill it.
- The final delivery attempt (of up to three) failed. The event is dropped rather than queued, and nothing tells you it was lost.
- Your endpoint was disabled when it was emitted. Re-enabling doesn't replay it.

A dashboard that has to reflect every transition needs a reconciliation step: list or fetch the resources through the API and correct your records from the results.